**Caching still on for a non-default Sonnet or Opus version**

Claude Code keeps caching prompts for Sonnet 5 after the Sonnet disable variable is set if your default Sonnet is a different version, such as Sonnet 5.6. The same limit holds for Opus. To switch caching off for a non-default version, set `DISABLE_PROMPT_CACHING` to `1`, which applies to all models. The narrower variables, each reaching only the default version of its model, are `DISABLE_PROMPT_CACHING_SONNET` and `DISABLE_PROMPT_CACHING_OPUS`.

```bash
DISABLE_PROMPT_CACHING=1 claude
```